Why does the procedure for moving files differ from one self-hosted Claude Managed Agents setup to another? The place where an agent keeps its files is not served by any API, so each way of running sandboxes has its own route for inputs and outputs. That place is the sandbox's working directory, and deployments on Docker Compose or Kubernetes locate it at `/workspace`.